A cost tracker that reads Claude API responses has to treat fetches and searches differently: a search adds a charge on top of tokens, and a fetch does not. For the response below, which shows one fetch, only the token counts produce cost.

```json
{
  "usage": {
    "input_tokens": 25039,
    "output_tokens": 931,
    "cache_read_input_tokens": 0,
    "cache_creation_input_tokens": 0,
    "server_tool_use": {
      "web_fetch_requests": 1
    }
  }
}
```

Had the call been a single search, `"web_search_requests": 1` would appear instead, and that count is billable. Both counts live in the `server_tool_use` object within `usage`.